Oksana organizes an amateur choir and has her singers' details saved as vCard contact files. She wants her AI assistant to hold them in its own address book, keep them current and export them again later.

Inkbox, a plugin in the Claude marketplace, lets an assistant maintain a contact book. Its listing shows two tools for vCard import and export:

```
inkbox_contacts_vcard_import
inkbox_contacts_vcard_export
```

Seven more tools make up the rest of the contact set:

```
inkbox_contact_create
inkbox_contact_delete
inkbox_contact_get
inkbox_contact_lookup
inkbox_contact_update
inkbox_contact_rules_list
inkbox_contacts_list
```

Oksana can ask the assistant to import her vCards, update an entry when a singer's details change, and export the contacts when she needs them. All of these actions are scoped to the data of the single Inkbox identity she chose when she connected.